The Claude API's 400 `invalid_request_error` includes the case whose message is `prompt is too long`. It means that the input is larger than the model's context window. This is a different error from 413 `request_too_large`, which covers a request body over the maximum size or image data that is too large. Code that watches for context overflow should look for the 400 with this message.